**`claude attach` and related entries in `claude --help`**

`attach`, `logs`, `stop`, `respawn`, and `rm` were added to the output of `claude --help` in Claude Code 2.1.251 on August 28, 2026. The same release sharpened the message that `--resume` shows when the target is a background session that is still running. That message began naming the exact command to use, in this form:

```bash
claude attach <id>
```